A fallback model named for a previous model isn't necessarily permitted once a request moves to Claude Opus 5.6. Naming one that isn't allowed can produce a 400 error, regardless of which model the code started from. When migrating Messages API code that uses fallback models (beta) to `claude-opus-5-6`, check each entry of the `fallbacks` list, written `Fallbacks` in C# and Go, against the permitted fallback models.